Before adding message triage to his app, a freelance developer named Karim wants to know how many model requests each incoming message will trigger.

With the routing workflow in the Claude Cookbook's "Basic workflows" notebook (December 19, 2024), the answer is two LLM calls per input. The first classifies the input, explaining its reasoning and naming a route. The second answers the input using the specialist prompt stored under that route's name. These lines come from the Python `route()` function, with `llm_call` and `extract_xml` imported from the notebook's `util` module:

```python
route_response = llm_call(selector_prompt)
route_key = extract_xml(route_response, "selection").strip().lower()
selected_prompt = routes[route_key]
return llm_call(f"{selected_prompt}\nInput: {input}")
```

Like the notebook's other workflows, routing trades cost or latency for potentially improved task performance. Karim should treat the function as a starting point, because it is a sample implementation meant to demonstrate the concept, not production code.